**Task status lag in agent teams**

Task status in a Claude Code agent team (experimental) can lag behind the real state of the work. Teammates, the Claude Code instances that work under a lead session, sometimes fail to mark tasks as completed, and that blocks the tasks that depend on them. If a task appears stuck, check whether the work is actually done. Then update the task status manually, or tell the lead to nudge the teammate.